Claude Tag endpoints for Claude Enterprise organizations were added to the Anthropic TypeScript SDK in version 1.3.0 on 2026-10-23. Version 1.8.0 followed on 2026-11-10 with two more Claude Tag changes. It added `reply_mode` to Claude Tag's Slack channel settings, and it added Claude Tag metrics to two analytics reports, the summaries report and the users report.